The **Workspace** column and **Workspace** filter help locate App Attest app integrations, the registrations that let iOS and macOS apps call the Claude API from the device. Both are on the App integrations page of the Claude Console, at `platform.claude.com/keys/app-integrations`. The list there spans every workspace in the organization. The column tells which workspace an integration belongs to, and selecting a workspace in the filter narrows the list to that one.